**MIRROR_DISCLAIMER.md in anthropics/claude-code-action**

The file `base-action/MIRROR_DISCLAIMER.md` in the GitHub repository anthropics/claude-code-action holds a notice headed "This is a Mirror Repository". It states that the repository carrying the Claude Code Base Action is an automated mirror of the `base-action` directory from anthropics/claude-code-action. The Claude Code Base Action is a GitHub Action that runs Claude Code within GitHub Actions workflows, so that custom workflows can be built on top of Claude Code.